Grace oversees developer tooling at a game studio. She wants a PHP script to handle the organization's centrally controlled configuration for Anthropic's coding tool, and a colleague's screenshot-analysis service needs a clearer failure message for oversized pictures.

Two consecutive releases of the Anthropic PHP SDK address these needs. Version 1.11.0, released on 2026-11-19, added Claude Code managed settings to the Admin API, which is what Grace's script should use. It also added the `sandbox_egress_restricted` error to Admin API plugin methods, so her script should expect that error if it manages plugins too.

Version 1.12.0 followed on 2026-11-20 and added the `image_dimensions_too_large` error code, which the colleague's service can match to show a specific message. Upgrading to 1.12.0 or later covers both releases.